**What if I just join my paragraphs into one string?**

*Simplest thing for me is concatenating a page and sending it as a single text entry in the search result. Any downside?*

It is valid, but the citations lose precision. In the Claude Messages API, a text block is the minimal citable unit of a `search_result`, so a result with one block has only one thing to cite. Every citation of it carries the entire text in `cited_text`, with `start_block_index: 0` and `end_block_index: 1`, whichever sentence supported the answer. You still learn which result was used, through `source`, `title` and `search_result_index`. If your application needs to show the relevant passage, send the page as several smaller text blocks in the `content` array.